The 403 without an error code, whose message can begin `Your API key can delete this kind of`, is a Claude Compliance API response to a delete in the new projects experience. It says that the key deletes only inside its own organization and that this organization does not hold the project. A Compliance Access Key created in claude.ai after June 2026 is limited in this way. To fix it, send the request with a key covering only the project's organization.